Groups are how a custom role, such as one with the Enterprise-plan **Claude Tag Admin** permission, reaches people: the role applies to the members of the groups it's assigned to. To make a new group, go to **Organization settings > Groups**, select **Add group**, name it, pick the role under **Roles**, add the member under **Members**, and select **Add group**. For a group the member already belongs to, open the role on the **Roles** page and add that group on its **Details** tab.